Skill sharing in Claude is off by default for organizations with HIPAA readiness or other regulated configurations. The default matters for plugins too, because sharing a plugin with specific people follows the skill sharing setting. In such an organization, turning skill sharing on also turns on plugin sharing with people.